**Getting one comparison view instead of three charts**

Three separate charts are not what a person wants when the aim is to weigh three budget futures against each other in one look. The way to get a single comparison view from Claude in chat lies in the prompt's wording. Say that the scenarios should appear "side by side," and ask for a toggle "between dollars and percentages."